Replies that appear all at once in a Claude Managed Agents chat, with no `event_start` ever arriving, do not necessarily point to broken streaming code. Token previews are gated by organization, and for an organization outside the rollout the request for them is ignored without any error. The assistant-ui × Claude Managed Agents quickstart runs one code path whether previews arrive or not. The feature in question came with the 2026-07-01 Managed Agents update and is called `event_deltas`.